Some scripts in Agent Skills destroy data or change state, and two design options address them. One is a possible gate on destructive operations: authors should consider requiring explicit confirmation flags (`--force`, `--confirm`) or other safeguards matched to how risky the operation is. The other is a preview, so the agent can see what a destructive or stateful operation will do, and the flag that provides it is `--dry-run`.